A legal operations manager is writing a short guide for the product lawyers on her team and wants to tell them what will happen when they ask to edit their settings.

For the product-legal plugin in Anthropic's claude-for-legal repository, the `/product-legal:customize` skill lays out six steps for Claude. First it reads the config. Second, it shows a grouped map of the profile with a one-line summary of each current value. Third, it asks: "What would you like to adjust? Pick a section, or describe the change in your own words." Fourth, it makes the change. Fifth, it routes shared-profile changes, such as company name or jurisdictions, to `company-profile.md`. Last, it closes by saying the next output will reflect the change and that `/product-legal:customize` can be run again anytime.